Account creation and login are the only two purposes served when a Claude account is used to access a supported plugin. According to Anthropic's Claude changelog entry of December 16, 2026, this option was offered as a beta to users on the Free, Pro, Max, Ultra, and Team plans. The feature with that scope and that plan availability is signing in with Claude.